`agent.py` in the "Ship Your First Managed Agent" workshop holds stub functions grouped into four parts, and their comments are Claude Code's specification. According to the workshop's CLAUDE.md, the stub comments give the exact call shapes and the values that cannot be looked up: model constants, mount paths and the beta header. Claude Code uses them as written and implements only the requested part's functions, along with small additions the comments name in earlier functions, such as the roster in `setup_agent()`, the memory resources in `start_session()` and the second skill.